**`tool_choice` treats the wait tool like the others**

`tool_choice` can select the wait tool, which Claude uses to wait for async tool results on the Claude API (type `wait_20261101`, name `wait`). The reason is that this tool counts among the request's tools. In requests where forced tool use is allowed, a `tool_choice` of `any` may result in a `wait` call, and a `tool_choice` of `tool` may name `wait` directly.